An infrastructure engineer for a customer-support helpdesk on the Claude API supplies the company's own encryption key. His runbook says that every retained message sits under that key, and he wants to check whether the sentence has an exception.

It has one. With a customer-managed encryption key (CMEK), content that Anthropic preserves, a rare step that keeps specific content beyond the standard retention window, is re-encrypted outside the customer's key. This lets the investigation continue independent of that key. All other retained content remains under the customer-managed key.

Access Transparency makes the key movement visible: a `cmek_preserve` event on the Compliance API Activity Feed is the customer's record that it occurred. The engineer amends the runbook and filters the feed with `activity_types[]=cmek_preserve`, where `resource_details.id` identifies the content (it can be null) and `accessed_at` says when it was preserved.